**Why is interrupt latency so uneven in Claude Managed Agents? Sometimes the agent halts at once, and sometimes it takes noticeably longer.**

The delay depends on what the agent is doing when your `user.interrupt` arrives. A model response in progress stops immediately. While tool calls are running, the interrupt can take longer to apply.

Two signs tell you that it is still pending. The session status stays `running`, and the interrupt's `processed_at` timestamp, which is set when an event finishes processing, stays `null` (`None` in Python). You can inspect it in the session's event history with the Python SDK:

```python
events = client.beta.sessions.events.list(session.id)
for event in events.data:
    print(f"[{event.type}] {event.processed_at}")
```

Managed Agents is in beta, with the header `managed-agents-2026-04-01`.